Paid-social work that takes several steps can combine campaign analysis, creative research, planning, and builds that are approved and left paused. For Meta and TikTok, the Adspirer Social Ads plugin for Claude includes an agent to coordinate those steps by drawing on the plugin's skills. The agent's name is `adspirer-social-advertising-agent`.